**Employment-legal plugin: way to work with no matter selected?**

Yes, the `none` subcommand does that:

```
/employment-legal:matter-workspace none
```

A matter workspace, in the employment-legal plugin of Anthropic's claude-for-legal repository, keeps one client or engagement's context separate from every other, and the `Active matter:` line in the practice-level CLAUDE.md records which workspace is in use. For `none`, the matter-workspace skill instructs Claude to set that line to `none — practice-level context only` and to confirm with you. You are then detached from any active matter and working at practice level only.